Moving designs and slide decks (beta) to a new computer in Claude Desktop takes two conditions at import: the new computer must allow them, and the user must pick "Import as my own". Comments and script-saved data are left behind, and later removal of the import deletes the items together with subsequent changes. Exports in third-party (3P) deployments began to include them on 2026-12-01, when v18.19841.1 changed `claudeAiImport.exportEnabled`.